**Do I have to send a version header when calling the chat projects analytics endpoint, and what value goes in it?**

For Get Chat Project Usage, the beta Claude API call at `GET /v1/organizations/analytics/apps/chat/projects`, the `anthropic-version` header is an optional string. Anthropic's example request includes it anyway, with the value `2026-10-21`:

```bash
curl https://api.anthropic.com/v1/organizations/analytics/apps/chat/projects \
    -H 'anthropic-version: 2026-10-21' \
    -H "Authorization: Bearer $ANTHROPIC_API_KEY"
```

Copying that value keeps your request identical to the example. The value looks like a date, but it does not pick the day you are reporting on; that is the job of the `date` query parameter. The actual requirements are a Claude Enterprise plan and an API key scoped to `read:analytics`.